T, R, O, D, and L are single-letter shortcuts for adding objects in Claude Slides, Claude's presentation editor, on both Mac and Windows. T adds a text box, R a rectangle, Shift+R a rounded rectangle, O an oval, D a diamond, L a line, and Shift+L a connector. They work when you're not typing and focus isn't on the formatting toolbar or in the properties panel. The new object appears selected, and Cmd+Z (Ctrl+Z on Windows) removes it. A new text box opens for typing, so press Escape before undoing it.